One page is the default for an Equity Research tear sheet, where density is the convention, while documents for IB / M&A, Corp Dev and Sales / BD audiences may run 1-2 pages. A user's own length preference takes priority over these numbers. When the material runs past the target, Claude follows the audience-specific reference file, such as `references/equity-research.md`, which names the sections to cut first. The defaults appear in Step 4 of the tear-sheet skill in the S&P Global plugin (GitHub repository anthropics/financial-services).